**Other AssumeRoleWithWebIdentity error codes in Claude Tag**

`AssumeRoleWithWebIdentity` events for a Claude Tag federated AWS role can carry CloudTrail error codes besides `InvalidIdentityToken` and `AccessDenied`. AWS's STS documentation describes those other codes. The checks for the two common codes still help: they cover the IAM OIDC identity provider (its URL and audience list) and the role's trust policy conditions. If both sets of settings are correct, the identity token that Claude presented is fine.